An agent that should go on working and answering messages while its tool calls are still running needs async tools switched on, and in the Anthropic Terraform provider that means `async_tools = { enabled = {} }` on `anthropic_beta_deployment`, available since release 0.2.0 of 2026-12-15. Newly created deployments start with the feature disabled. Deleting the line does not switch it off, since the existing value stays; the off state has to be stated explicitly:

```hcl
async_tools = { disabled = {} }
```